**What does the review-pr file in the claude-cookbooks repo actually do?**

It defines a slash command for reviewing pull requests. The file lives at `.claude/commands/review-pr.md` in the anthropics/claude-cookbooks GitHub repository, and its own description reads "Review an open pull request and optionally post the review to GitHub". The word "optionally" matters, because producing a review and publishing it are separate steps. The command takes one argument, exposed in the file as `$ARGUMENTS`, which identifies the pull request to review. You can supply either the PR number or the PR's URL, and the command's GitHub CLI calls use whichever value you give.